**Q: My memory store on Amazon Bedrock has an outdated description and I'd honestly rather have none at all. How do I wipe it? Also, how long can one be if I rewrite it instead?**

Send an empty string. On the beta Update a Memory Store endpoint for Claude Managed Agents on Amazon Bedrock (`POST /anthropic/v1/memory_stores/{memory_store_id}`), this body clears the description:

```json
{"description": ""}
```

If you decide to rewrite it, put the new text in that same `description` field and stay within 1,024 characters:

```json
{"description": "Per-user preferences and project context."}
```

The parameter is optional and its type is string or null. The empty string is the value defined for clearing it.